**Deviations and gaps in the example /nda-first-review skill**

The example Claude skill `/nda-first-review`, a saved workflow for checking an NDA against a team playbook, treats deviations and gaps differently. A deviation is a clause that departs from a playbook position, and it gets the fallback wording plus one plain-English line for the deal team. A gap is a position that no clause addresses. There the skill writes "no clause found" and names the sections it read.